**WAF exemption for a Claude Code LLM gateway**

A WAF (web application firewall) exemption is required for the path of an LLM gateway that serves Claude Code: the path must be excluded from request-body inspection. Claude Code prompts carry source code and XML-style tags, and these match cross-site-scripting body rules. Without the exemption, a WAF in front of the gateway returns `403` on real sessions. Short test requests still pass, so a successful minimal test does not show that the exemption is in place.